### Surely the billing button is styled differently from the login one?

*I assumed anything that touches billing would get its own color or icon, so I scheduled time for a second design.*

You can drop that task. In Claude Platform OAuth (beta), the Claude sign-in button and the Claude Linked billing button share one design. Compare Anthropic's two HTML samples and only two things change, the `href` and the words:

| | Sign-in button | Linked billing button |
|---|---|---|
| `href` in the sample | `/auth/claude` | `/claude/billing/link` |
| Words in the sample | Sign in with Claude | Link your Claude organization |

The `claude-button` class and the inline SVG logo are identical in both, and both samples need the Claude button CSS. Because Claude Platform OAuth is prerelease, endpoints, parameters and behavior can change during the beta, and it might not be suitable for production use.